For an application on Claude Opus 5.6 that wants a faster latency rating and a lower price while keeping the same limits, the model to compare is Claude Sonnet 5.6. Context stays at 1M tokens and max output at 128K. Adaptive thinking remains always on, effort still defaults to `medium`, and the reliable knowledge cutoff is October 2026 for both. What changes is the base price, from $4/$20 to $2/$10 per million input/output tokens, and the latency rating, from Moderate to Fast.